**Capping the wait for a stream to begin on a cloud upstream**

An operator who routes Claude apps gateway traffic to Bedrock, Vertex, Foundry or another cloud upstream can bound the time a stream is given to begin. Once that time runs out, the outcome is either failover or a 502 response. The limit applies when the operator sets a value, and Claude Code 2.1.295, dated October 8, 2026, made it work on these cloud providers. The key is `timeouts.upstream_ttfb_ms`.